# Charge and hydrophobicity descriptors in Binder Gauntlet, compared

The back-tests of Binder Gauntlet, Anthropic's guide and skill for de novo miniprotein binder design, describe charge and hydrophobicity with parallel kinds of measure.

| Kind of measure | Charge | Hydrophobicity |
|---|---|---|
| Whole sequence | isoelectric point; net charge at pH 7.4 | GRAVY (mean Kyte–Doolittle hydropathy) |
| Composition | fraction of D, E, K, R | aromatic fraction (F, W, Y) |
| Longest run | longest charged run | longest run of A/F/I/L/M/V/W/Y |
| Window | extreme net charge over any 10 residues | highest mean hydropathy over any 7 residues; number of 7-residue windows with mean ≥ 1.5 |
| Surface region | largest positive (K, R) and negative (D, E) | largest hydrophobic, unbound and again with interface residues removed |
| Surface share | none listed | share of unbound surface carried by F/I/L/M/V/W/Y; hydrophobic share of the surface left exposed in the complex |

Alanine is handled differently in two places. It counts toward the longest hydrophobic run, but it is deliberately excluded from the unbound surface share.

Three definitions underlie the surface rows. "Exposed" means relative accessibility ≥ 0.20 with the binder on its own. An "interface residue" gives up at least 1 Å² once the partner is present. A "surface region" is built around each exposed residue of a class by summing the accessible surface of every exposed same-class residue with its Cβ within 10 Å, and the largest such sum is reported. The back-tests call this a residue-level analogue of the spatial-aggregation-propensity neighbourhood sum and distinguish it from a clustered patch.